**The `read_reason` field of a compliance review item**

`read_reason` states why an item returned by `GET /v1/compliance/review/items/{item_id}` is readable. That endpoint is Get Review Item, a beta part of the Claude API's Compliance API. The type `safeguards_review` means Anthropic flagged the item for your organization to review. New types can appear, so code should accept one it doesn't know.

```json
"read_reason": {
  "type": "safeguards_review"
}
```